It is late on a Thursday, and Luis, who runs his city's Claude for Government tenant, leaves for vacation in the morning. He starts drafting a request to Anthropic asking them to give his colleague Ana top-level access, worried that it won't be processed before his flight.

He can delete the draft. Adding a tenant administrator, a member of the list that can use the tenant admin portal, is self-service in Claude for Government and needs nothing from Anthropic. Luis does it himself in the **Add admin** section of the Admins page: he selects Ana from the search results, clicks **Grant admin** and confirms. The grant applies immediately, and the tenant admin view becomes available to Ana the next time she loads the portal.